**I fixed one typo in my system prompt and the cached tokens vanished**

*Surely Claude's prompt caching tolerates a tiny edit? The meaning didn't change at all.*

It doesn't compare meaning. A cache hit needs prompt segments that are 100 percent identical, covering all text and all images up to and including the block marked with cache control. Your corrected typo sits inside that range, so the earlier entry no longer matches. Replacing an image inside the range has the same effect.

If you use explicit breakpoints, meaning you place `cache_control` directly on individual content blocks, there is a second thing to verify: the markers must be in the same locations from one call to the next. When hits disappear, compare both the cached content and the marker positions across calls.